**Q: New to agents here. Do I have to write a system prompt telling Claude to check its memory before it starts working?**

You can skip that. Whenever the memory tool appears in a Claude API request's `tools`, the API adds a memory protocol to the system prompt on its own. This entry is enough:

```json
{"type": "memory_20250818", "name": "memory"}
```

The added instruction covers three things. It tells Claude to run the `view` command on its memory directory before doing anything else, looking for earlier progress. It asks Claude to record status, progress and thoughts in memory while working. Finally, under the label "ASSUME INTERRUPTION", it warns that the context window might be reset at any moment and that unrecorded progress could be lost. You still implement the client-side handler that runs the file operations.